`amazon-products.jsonl` is the sample dataset in the February 2024 Claude Cookbook Python notebook "Retrieval-augmented generation using Pinecone". It holds over 10,000 Amazon product descriptions. After downloading the JSONL file, the notebook reads it line by line, skips malformed lines and loads the rest into a pandas DataFrame:

```python
import pandas as pd

data = []
with open("amazon-products.jsonl") as file:
    for line in file:
        try:
            data.append(eval(line))  # noqa: S307
        except (SyntaxError, ValueError):
            # Skip malformed lines in the dataset
            pass
df = pd.DataFrame(data)
```

The DataFrame's `text` column is what later gets embedded.